**Briefing a managing partner in one page**

Firm leadership may need to understand a case in about 90 seconds, which a full discovery analysis doesn't allow. A scannable single page covering the main weaknesses in the other side's case, the best evidence and the suggested next steps meets that need. The lawyer can get it by continuing the conversation with Claude and asking it to shorten and reshape the existing analysis into that format.